One failed check is enough to stop delivery of an initiation report: Claude must fix the problem first. Among the things counted are pages, words, charts and tables. The word count has to fall between 10,000 and 15,000, the page count between 30 and 50, embedded charts between 25 and 35, and tables between 12 and 20. These counts open the quality checklist at Step 7 of Task 5 (Report Assembly) in the initiating-coverage skill, from the equity-research plugin in Anthropic's anthropics/financial-services repository.